**Q: My client still sends the fine-grained tool streaming header from our Claude Sonnet 4.5 days. On Claude Sonnet 5.6, I get a 400 as soon as I add computer use. I thought leftover headers were harmless?**

This one isn't. On Claude Sonnet 5.6, sending `fine-grained-tool-streaming-2025-05-14` with a computer use or browser use toolset returns a 400 error. Remove the header, and set this field on each user-defined tool that needs the behavior:

```json
{
  "eager_input_streaming": true
}
```

The setting now belongs to individual tools, so add it to every one of your own tool definitions that relied on the header. The same replacement applies to Messages API code migrating from Claude Sonnet 4 or Claude Haiku 4.5.